**I tried `fallbacks: 'claude-opus-4-8'` in my PHP request to Claude Fable 5.2. Is a plain model string the right shape?**

No. `fallbacks` takes a list of arrays, and each inner array names its model under a `'model'` key. The parameter belongs to a beta feature, server-side refusal fallback, so the request also needs the `betas:` argument and has to go through the beta messages call:

```php
$message = $client->beta->messages->create(
    model: 'claude-fable-5-2',
    maxTokens: 16000,
    messages: [
        ['role' => 'user', 'content' => 'Review this deployment script.'],
    ],
    fallbacks: [['model' => 'claude-opus-4-8']],
    betas: ['server-side-fallback-2026-07-01'],
);
```

Note the double brackets: the outer pair is the list, and the inner pair is one fallback entry. Without fallbacks, a request that Claude Fable 5.2 refuses just stops.